`@opentelemetry/api`, `@opentelemetry/context-async-hooks`, `@opentelemetry/core` and `@opentelemetry/sdk-trace` are the four OpenTelemetry packages imported next to `@anthropic-ai/sdk` in a console-tracing setup for the Anthropic TypeScript SDK. The first supplies the `context`, `propagation` and `trace` objects used for global registration. The second supplies the context manager, the third supplies three propagator classes, and the fourth supplies the tracer provider, span processor and console exporter.

```typescript
import Anthropic from "@anthropic-ai/sdk";
import { context, propagation, trace } from "@opentelemetry/api";
import { AsyncLocalStorageContextManager } from "@opentelemetry/context-async-hooks";
import {
  CompositePropagator,
  W3CBaggagePropagator,
  W3CTraceContextPropagator,
} from "@opentelemetry/core";
import {
  ConsoleSpanExporter,
  SimpleSpanProcessor,
  TracerProvider,
} from "@opentelemetry/sdk-trace";
```